Keeping Claude inside one folder and making it test before it builds are two goals that short prompt lines can address when a long task resumes in a brand new context window. For the second goal, the line is "Manually run through a fundamental integration test before moving on to implementing new features." For the first, a developer can write:

```text
Call pwd; you can only read and write files in this directory.
```

These lines are prescriptive startup instructions, which Anthropic suggests when starting fresh instead of using compaction.